**The "Switch focus to Editor" shortcut in JetBrains IDEs**

"Switch focus to Editor" is the terminal shortcut that Anthropic's `claude-code-monitoring-guide` troubleshooting guide says to remove in JetBrains IDEs such as IntelliJ and PyCharm. Removing it fixes the ESC key not working for Claude Code. The path is Settings → Tools → Terminal, followed by a click on "Configure terminal keybindings", after which the shortcut can be deleted. The guide lists this fix among its solutions for commands hanging or freezing.